Spotting a mistake in a message that's still waiting in Claude Code's queue isn't final. You can pull queued messages and commands out of the queue and back into the input box, where each gets its own line above whatever draft you had. Pressing `Enter` after editing requeues the text as a single entry, not as separate ones, and clearing the box discards it. The key is `Up`, pressed while on the input box's first line. `!` shell commands have stricter conditions for coming back.